**Moving an old memory to an archive path**

An outdated formatting note can be relocated within its store instead of being deleted. In Claude Managed Agents, where memory stores (beta) persist agent information across sessions, a rename or move is an ordinary update that gives the memory a different `path`. The request goes to `POST /v1/memory_stores/{memory_store_id}/memories/{memory_id}`. Using Python, with `mem` as the note and `store` as the store containing it, call `memories.update`:

```python
client.beta.memory_stores.memories.update(
    mem.id, memory_store_id=store.id, path="/archive/2026_q1_formatting.md"
)
```